Going deeper on one relationship, such as attendance and GPA in a student survey, does not mean losing the overview of the whole dataset. When the Claude app (web or desktop at claude.ai) has charted an uploaded CSV as a grid of every variable pair, a scatter plot for any single pair can expand underneath while the grid remains where it is. The action that opens it is a click on that pair's cell in Claude's correlation matrix.